**What's actually inside the Build Once AI Pages plugin? Just a connector and a skill?**

That's correct, the plugin has two components. Build Once AI Pages, which the Claude marketplace lists as a plugin for publishing and hosting web pages from an AI, includes a connector named Buildonce and a skill named `publish-and-host`. The Buildonce connector is the piece that connects to `mcp.buildonce.ai`. The `publish-and-host` skill is the piece described as publishing and hosting a web page made in the conversation, putting it online at its own Build Once address. Those two items make up the whole "What's included" list on the plugin's marketplace listing.